Twice this week, a data engineer typed a question for Claude while the Claude Code prompt was set to take a shell command. He wants the frame around the input box to look obviously different in the two cases.

Claude Code custom themes give the two borders separate tokens. The `promptBorder` token sets the input box border color. The `bashBorder` token sets the input box border when he is entering a `!` shell command. Giving them contrasting values makes the state visible at a glance. A custom theme is a JSON file in `~/.claude/themes/`, and the tokens go in its `overrides` object:

```json
{
  "name": "Borders",
  "base": "dark",
  "overrides": {
    "promptBorder": "#64748b",
    "bashBorder": "#f97316"
  }
}
```

With this theme selected in `/theme`, the border is slate for normal messages and orange for `!` commands.